One request, one task: after finishing a piece of work on an equity research initiation report, Claude is instructed to hand over the outputs, confirm that the task is complete and stop. It should not assume that the user wants to continue, and it should never run tasks back to back automatically. The next task begins only on an explicit user request. This rule is the single-task mode of initiating-coverage, the five-task skill in Anthropic's anthropics/financial-services repository.